A Claude user looking through exported account data for a saved Personal Finance dashboard won't find one, because exports don't cover that dashboard yet. Saved monthly recaps fare differently: a Claude data export does carry them, with some exceptions, which means that not every recap is guaranteed to appear in the download.